Swagger's listing in the Claude marketplace on claude.com includes six tools whose names refer to APIs:

- `search_apis_and_domains`
- `get_api_definition`
- `create_or_update_api`
- `create_api_from_prompt`
- `scan_api_standardization`
- `standardize_api`

They are the last six of the 22 tools on the listing, following those for portals, portal products, tables of contents and documents. Two have names about creating an API, and two have names about standardization.